**Getting a prompt before Claude uses its shell tool in Claude for Government**

Under the Claude for Government defaults, Claude's shell commands can run with no prompt to the member. An administrator who wants Claude Desktop to ask the member first, before Claude uses its shell tool, turns on a switch in the Integrations category of the **Config** page. That switch covers Claude Desktop and Claude Code and is called **Require approval for each command**.